An event organiser is contacting possible sponsors. Some have asked her to come back later, some threads are finished, and a few need a reply. She asks whether Claude can act on these threads or only read them.

Her outreach runs on La Growth Machine (LGM), a multichannel sales outreach platform, and the La Growth Machine extension for Claude lists tools that take action. Four of them manage the state of a conversation:

```
snooze_conversation
unsnooze_conversation
archive_conversation
unarchive_conversation
```

Snoozing and archiving each come with a matching tool that undoes them by name. Two more tools send messages, one for LinkedIn and one for email:

```
send_linkedin_message
send_email_message
```

To use them, she installs the extension from the Claude marketplace and enters her LGM API key.